A log parser at a sound-design studio stops on an event name it has never seen: `claude_plugin_archive_accessed`. It appeared the morning after a new inventory script began reading add-ons and outside tools from Claude Enterprise, and the developer braces for an event per call.

There won't be one. In the Compliance API's Activity Feed, `claude_plugin_archive_accessed` marks a download of a plugin's files from a member's personal marketplace. That download is the only Plugins API read that the feed can record. Listing or retrieving plugins, versions and marketplaces leaves no activity, and neither does listing installation settings or shares.

Reads in the Connectors API, which is in beta for Claude Enterprise and unavailable with HIPAA readiness enabled, record no activity at all. The parser needs one new case for this event, and the script should log its other reads itself if the developer wants them counted.